`client.organization.workspaces.rate_limits.list()` is the Python SDK method of the Claude Rate Limits API that lists one workspace's rate limit overrides. The workspace ID is passed as a positional argument. Iterating over the returned object fetches more pages as needed. The client must hold Admin API credentials, and keys scoped to a single workspace don't work.

```python
client = anthropic.Anthropic()

rate_limits = client.organization.workspaces.rate_limits.list(
    "wrkspc_01JwQvzr7rXLA5AGx3HKfFUJ"
)

for entry in rate_limits:
    for limit in entry.limits:
        print(f"{limit.type}: {limit.value}")
```